**Questions and answers: availability and limits of unified Claude for Team organizations**

*What is the new unified Claude experience?*
It brings chat and Cowork together on web, desktop, and mobile, so users don't choose between them before starting. Team plan owners control it with the Chat and Cowork unified setting in Organization settings > Capabilities.

*Can an organization with zero data retention (ZDR) use it?*
No. The unified experience isn't available yet to ZDR organizations. Their owners can't turn on Chat and Cowork unified, and their members continue with chat and Cowork as separate experiences. The default-on date of December 1, 2026 and the February 1, 2027 end date for the separate experience don't apply to them.

*Does a Team plan include Efficient mode?*
It does not. Efficient mode isn't available on Team plans, which is one of the current limitations of the unified experience.

*Our owner hasn't turned the feature on. Why is there a Chat and Cowork unified page in analytics?*
The page is tied to eligibility and not to the state of the setting. Every organization that can turn on the unified experience gets the page, whether the experience is on yet or not.

*Who can open that page, and what does it show?*
Admins who can view analytics find it under Apps in the analytics dashboard. It reports daily active users for the unified experience.